**Questions and answers: missing information during Claude for Manufacturing onboarding**

The `onboarding` skill of the Claude for Manufacturing plugin keeps a gaps list, a record of what setup still lacks. These answers cover how its instructions to Claude treat information that a plant cannot supply.

*What happens when a plant has no example of a template?*
The user can defer, and the skill says to be honest about that instead of implying urgency. A plant that has never run a trade study has no reason to hand over a trade study memo template on day one.

*Could a generic 8D format fill in meanwhile?*
No. Template structure comes from a real example only. An 8D required by a customer has a contractual shape, and in the skill's words "a plausible-looking substitute is worse than an admitted gap."

*What if the margin answer is "depends on the job"?*
Margin is asked in plain words, never as JSON, and is normally recorded as a `default` with `by_customer` and `by_job_type` overrides matching `MFG_MARGIN_RULES`. An answer that does not fit that shape is recorded as said and placed on the gaps list.

*Is "I'd have to ask" acceptable for a labor or burden rate?*
It is a complete answer. A marked placeholder is recorded along with its assumption, and the gaps list names the rate without showing a value. Once the real number arrives, through a request such as "update our labour rate", the rate becomes confirmed and leaves the list.

*What if the plant has no downtime cost per hour?*
It receives a placeholder and a gaps-list row like any other rate. Calculating it from labor and burden is ruled out because the result would be too low.

*What if nobody said who supplied the rates?*
The skill has Claude ask. Every confirmed rate carries a name and a date, and the name is never inferred.